**Why a Claude spend export may not show all activity**

Two things can explain why an export shows less than an organization expects from its Claude use. First, spend figures in Team and Enterprise analytics run a day behind and update once daily. Second, a seat-based Enterprise plan with usage credits turned on exports only the spend above its seat allotment, whereas a usage-based Enterprise plan exports everything the organization used. The file in question is the spend report exported from the Analytics dashboard.